# Code review: embedding, search and storage in ContextualVectorDB

`ContextualVectorDB` is the Python class in the Claude Cookbook's contextual retrieval guide (September 13, 2024) that stores chunks prefixed with Claude-written context. These notes cover what happens once the context exists.

**Embedding.** The vectors come from Voyage AI's `voyage-2` model. Texts are sent 128 at a time and the per-batch results are flattened into a single list:

```python
batch_size = 128
result = [
    self.voyage_client.embed(texts[i : i + batch_size], model="voyage-2").embeddings
    for i in range(0, len(texts), batch_size)
]
self.embeddings = [embedding for batch in result for embedding in batch]
```

**Search.** `search(query, k=20)` first looks in the `query_cache` dictionary. A query seen before reuses its stored vector; a new one is embedded with `voyage-2` and cached. Ranking is a NumPy dot product, sorted from highest to lowest and cut at `k`:

```python
similarities = np.dot(self.embeddings, query_embedding)
top_indices = np.argsort(similarities)[::-1][:k]
```

Every hit comes back as a dictionary holding `metadata` and `similarity`. With nothing loaded, the method raises `ValueError("No data loaded in the vector database.")`. That check comes after the query is embedded.

**Storage.** `save_db` writes one pickle file at `./data/{name}/contextual_vector_db.pkl`:

```python
data = {
    "embeddings": self.embeddings,
    "metadata": self.metadata,
    "query_cache": json.dumps(self.query_cache),
}
```

The query cache is serialized to JSON before pickling, and `load_db` reverses that with `json.loads`. `load_db` only restores an existing database. If the file is absent it raises a `ValueError`, and the caller has to build a new database with `load_data`.